**Running a callback from a bracketed label in a Claude Code mod**

A word in brackets, such as `Save`, in a Claude Code mod's interface is how a pressable control looks by default. When the user uses it, the mod's own function runs. The element behind it is `Button`: `label` holds the word, and `onPress` holds the function. This JavaScript stacks the control in a column `Box`, with an empty function, `noop`, as a placeholder for real code:

```javascript
const noop = () => {}

Box({
  flexDirection: 'column',
  children: [Button({ key: 'save', label: 'Save', onPress: noop })],
})
```